An oral historian, Bongani, is importing long interview transcripts into his workspace and needs to know how much text fits in each piece he sends. Notion holds most text as arrays of rich-text objects, and the notion-api skill in anthropics/claude-tag-plugins lists the Notion API's limits on them. Each `text.content` is at most 2000 characters, and each `text.link.url` is also at most 2000 characters. Each `equation.expression` is at most 1000 characters. A `rich_text` array is capped at 100 items. A passage longer than 2000 characters therefore does not fit in one object, so Bongani splits it across several:

```json
[{"text": {"content": "..."}}, {"text": {"content": "..."}}]
```

He keeps each `content` within 2000 characters and each array within 100 items.